CSV exports from the usage analytics dashboard in the Claude admin console report Team and Enterprise plan usage, and they include spend broken down two ways: per seat and per surface. Administrators of Claude for M365 (Claude for Excel, PowerPoint, Word, and Outlook) use them for spend tracking. They apply to users who sign in with their Claude accounts directly, not to users who connect through a third-party platform such as Amazon Bedrock, Microsoft Foundry, or an LLM gateway.